**Q: I believe a plugin's MCP config file can be written either wrapped or unwrapped. Is that correct, and what does an entry look like?**

Correct. According to the cowork-plugin-customizer skill in Anthropic's anthropics/knowledge-work-plugins repository, both wrapped and unwrapped formats are supported. The example the skill gives is the wrapped form, with the server nested under an `mcpServers` key:

```json
{
  "mcpServers": {
    "github": {
      "type": "http",
      "url": "https://api.githubcopilot.com/mcp/"
    }
  }
}
```

For the endpoint, the skill says to use the `url` field from the results of `search_mcp_registry`, the tool that searches the MCP directory for available connectors.